Waiting for a person's reply before Claude's browser action proceeds fits an asynchronous function in TypeScript. The beta browser toolset in Anthropic's TypeScript SDK accepts one whose promise resolves to `true` to run the call or `false` to refuse it:

```typescript
const confirm = async (ctx: BetaConfirmContext): Promise<boolean> => {
  return askUser(`Allow ${ctx.member}?`); // askUser is your own function
};
```

A real prompt should also show the escaped page URL and input. The function is passed as `confirm`. Python's equivalent returns a plain `bool` and is typed `Callable[[BetaConfirmContext], bool]`.